**Starting from who runs the service**

An architect comparing ways to use Claude on a cloud provider can sort them by operator. For a service run by AWS itself, within the AWS security boundary, the offering is Amazon Bedrock. For a service run by Anthropic for AWS customers, it is Claude Platform on AWS. Where either Anthropic or Google may be the operator, the offering in question is Claude Models on Google Cloud.